**I assumed marketplace validation downloads every plugin, wherever it's hosted. We keep two on a non-GitHub Git server. Are they really being tested?**

They aren't tested during validation. The Plugins API's validation endpoints for Claude Enterprise organizations, `validate_repository` and `validate_archive`, don't fetch plugin sources on hosts other than GitHub. A plugin whose source is on such a host normally gets a warning with the code `marketplace_validate_source_not_checked`, which appears under `plugin_warnings` in the report.

The check for those two plugins happens later, when the marketplace actually synchronizes. Since warnings don't turn `valid` to `false`, your report can say `valid: true` while those sources remain unexamined. Read that warning as "not looked at yet" rather than as a pass or a failure.